Vaults have to be chosen when a Claude Managed Agents session is created, while tools and MCP (Model Context Protocol) servers can be changed later. The `vault_ids` field, which attaches vaults of credentials, is create-only. By contrast, an `idle` session accepts replacements for `agent.tools` and `agent.mcp_servers`. Such a replacement affects that one session and leaves the stored agent object as it was. The SDK method that performs it is `sessions.update()`.